**The `mcpServers` key**

`mcpServers` is the JSON key under which a Claude Code plugin lists its MCP servers by name. In the example from Anthropic's plugin-structure skill, each named server has three fields, `command`, `args` and `env`:

```json
{
  "mcpServers": {
    "server-name": {
      "command": "node",
      "args": ["${CLAUDE_PLUGIN_ROOT}/servers/server.js"],
      "env": {
        "API_KEY": "${API_KEY}"
      }
    }
  }
}
```

The `args` value locates the server file with `${CLAUDE_PLUGIN_ROOT}`, the environment variable used for paths inside a plugin.